"Safety screening metadata" is the name for records that Anthropic derives from its automated safety scans. Pattern identifiers and match indicators are two examples. For a customer using a customer-managed encryption key (CMEK), Anthropic holds this metadata outside that key, under Anthropic-managed encryption, and it remains readable if the key is revoked. The term does not cover conversation content; it covers records that the scans produce.